Under `server.resources` in the server values file, a Kubernetes deployment of self-hosted Claude Managed Agents has two values to adjust for dynamic workflows (beta), and they are of different kinds. `requests.cpu` expresses CPU as a request. `limits.memory` expresses memory as a limit. When workflow runs, the background scripts that agents write to start many agents, often approach 128 workflow agents at once with the default `scheduler.max_concurrent_turns`, the targets per server are 4 vCPUs and 8 GiB, plus 1 GiB with the Files API.